Counting one delivery twice is avoidable if a retry can be recognized as a retry. Anthropic resends an Inference hooks request to a Claude Enterprise organization's AI security server in a single circumstance, a failed connection attempt, and never once the server has responded. The second attempt reuses the identifier of the first. A server that tracks this identifier can drop duplicates, and one that records verdicts should file them under it. It is found in the `webhook-id` header.